To save setup time, a developer at a fleet-insurance quoting tool proposes recycling an idle workspace. It was linked to a broker whose pilot ended, and a new broker could simply receive access to it.

With Enterprise Frontier Safeguards (EFS) on Claude Platform, this shortcut misroutes data. A linked workspace is bound to one customer through that customer's user profile, and the customer can't be changed or removed. If the workspace and its user profile are reused for someone else, the new broker's safety data goes to the first broker's bucket and key.

The new broker needs its own setup: onboarding with a user profile that Anthropic approves, its own bucket and any key registered with that profile, and a new workspace created with **Use this workspace exclusively for one of your customers** selected, or with `user_profile_id` set through the Admin API.